**Tool Reference: Saga — Project Tracker for AI Agents**

Saga — Project Tracker for AI Agents is an MCP server, listed as a plugin in the Claude marketplace, that gives AI agents tools for tracking projects. Its listing counts 31 focused tools and says that they carry safety annotations. Many of the tool names follow the four levels into which Saga organizes work: Projects > Epics > Tasks > Subtasks.

**Tools by level**

- Projects, the top level: `project_create`, `project_list`, `project_update`
- Epics, below projects: `epic_create`, `epic_list`, `epic_update`
- Tasks, below epics: `task_create`, `task_list`, `task_get`, `task_update`, `task_batch_update`
- Subtasks, the lowest level: `subtask_create`, `subtask_update`, `subtask_delete`

Two further tools carry the `tracker_` prefix: `tracker_init` and `tracker_dashboard`.

**Template tools**

A template in Saga is a reusable set of tasks that supports variable substitution. Four tools handle templates: `template_create`, `template_list`, `template_apply` and `template_delete`.

**Batch operations**

Saga can act on several items in a single call, and the listing names two cases. An agent can create multiple subtasks at once, or it can update multiple tasks at once. Among the task tools, `task_batch_update` appears beside the plain `task_update`.

Templates and batch operations both deal with groups of items, for different purposes. A template holds a set of tasks so that it can be used again with its variables filled in. A batch operation creates several subtasks or changes several tasks in one call.